An entry in `web_tools.allowed_domains` covers the domain itself and its subdomains. On a self-hosted Claude Managed Agents server, the setting applies to every agent, and each is limited to the listed domains once the change is applied. Adding the setting also turns on the `web_search` and `web_fetch` tools. The list doesn't hold back search queries, which are sent to the search service whatever it contains.